Last month's test conversations are still readable, notices the developer of a language-tutoring app who is trying out agent access to a flashcard MCP server on Claude Managed Agents. He had assumed they vanished when each run ended, and he wants the feature's status written down correctly for his team.

The access mechanism is workload authorization grants, short-lived JWTs that an agent exchanges for an access token at a third-party OAuth server. They are a beta feature of the Claude API, available by request, under the beta header `managed-agents-2026-04-01`.

The old transcripts are expected. Sessions in Managed Agents are stateful resources, and a transcript persists until he deletes it. Workload authorization grants are not eligible for zero data retention (ZDR). The one exception is self-hosted Managed Agents under Legacy ZDR.